Events in a Claude Managed Agents (beta) stream don't always put a custom tool call before its result; the server's answer may come first. A C# client that ignored this could run a tool for a call that is already answered. The guard is a `HashSet<string>` of closed call IDs, checked with `!closed.Contains(call.ID)` before handling any `BetaManagedAgentsAgentCustomToolUseEvent`. The set is filled, and the dictionary of pending approved calls trimmed, whenever a `BetaManagedAgentsUserCustomToolResultEvent` appears:

```csharp
if (e.Value is BetaManagedAgentsUserCustomToolResultEvent result)
{
    approved.Remove(result.CustomToolUseID); // already answered, so don't run it
    closed.Add(result.CustomToolUseID);
}
```